One response can hold output from a model that refused when a Claude API request has server-side refusal fallbacks (beta) turned on. Position tells a Rust program which thinking and tool calls are the refusing model's: they sit before a marker in `message.content`. That marker is the `fallback` block, and the beta Rust SDK recognizes it with the test `block.kind() == "fallback"`.

```rust
let mut saw_fallback = false;
for block in &message.content {
    if block.kind() == "fallback" {
        saw_fallback = true;
    }
}
```